# Middle click, right click and mouse move compared

Three mouse actions in the computer toolset of the Claude API's beta Messages API are set side by side here. Each has an input type, which describes a single call, and a config type, which holds that action's config overrides.

| Action | Input type | Config-override type |
|---|---|---|
| `middle_click` | `BetaComputerMiddleClickInput` | `BetaComputerMiddleClickConfig` |
| `right_click` | `BetaComputerRightClickInput` | `BetaComputerRightClickConfig` |
| `mouse_move` | `BetaComputerMouseMoveInput` | `BetaComputerMouseMoveConfig` |

The descriptions of the two click actions differ only in the button they name. A `middle_click` call, carried in a `BetaComputerMiddleClickToolUseBlock`, clicks the middle mouse button, and a `right_click` call clicks the right one. Both act at the specified (x, y) pixel coordinate, and both fall back to the current cursor position when `coordinate` is omitted.

The description of `mouse_move` mentions no such fallback, and its `coordinate` field is not marked optional. In `BetaComputerMouseMoveInput`, that field is an array of numbers limited to two items at minimum and two at maximum. The pair reads as (x, y): x gives the distance in pixels from the left edge, and y gives the distance in pixels from the top edge.

On configuration the three are alike, since each action has its own override object named after it. The same pattern covers the actions that press and release the left button: `BetaComputerLeftMouseDownConfig` holds the overrides for `left_mouse_down`, and `BetaComputerLeftMouseUpConfig` holds those for `left_mouse_up`.